Dele, an operations analyst, keeps a dozen procedure documents and has been pasting all of them into Claude at the start of each conversation, in case one turns out to matter. Most of that text has nothing to do with the day's request, and he worries about crowding the conversation with it.

Skills in Claude address this through progressive disclosure. Skills are folders of instructions, scripts, and resources, and progressive disclosure means that Claude determines which skills are relevant and loads the information it needs for the task at hand. When Dele asks for something, Claude reviews the available skills, loads the relevant ones, and applies their instructions.

This approach helps prevent overload of the context window, and skills improve Claude's consistency, speed, and performance on many tasks. Dele can turn each procedure into its own skill, provided that code execution is enabled.